**Writing an internal runbook: do the comment-related refusals always use the words "attestation" and "comment"?**

They don't. On the Security posture page in claude.ai, the vocabulary changes for an accepted risk on an automatic control or an information-only control. There, the refusal messages say "accepted risk" where they would otherwise say "attestation", and "reason" where they would say "comment".

Your runbook should treat both vocabularies as the same two cases. A reason that the page no longer shows for your organization means contacting your Anthropic account team, with no retry and no clearing. A reason that couldn't be loaded means reloading the page and trying again, also without clearing. Describe the messages by meaning and timing too, since the displayed wording or language can vary.